While building a status widget for a design agency's intranet, a developer decides whether to show a control's recommended value by testing if the key exists in the JSON. The widget ends up printing "null" in several cells.

The data comes from the Compliance API's Security posture results endpoint, which reports on an organization's Claude security controls. In its responses every field is always present. A field with no value is `null` and is never left out, so a key-existence test is always true. This fragment of the allowed email domains control shows the pattern:

```json
"id": "allowed_invite_domains",
"current_value": "example.com",
"desired_state": null,
"attestation": null
```

The widget should test the value for `null`. In a typed model, fields such as `setting_name`, `current_value`, `desired_state` and `attestation` are best declared as required but nullable.